An agent that updates a car rental desk's fleet program crashes now and then while unpacking a click position that turns out to be `None`. Its developer had assumed every click arrives with a location.

In the beta computer toolset of the Anthropic Python and TypeScript SDKs (`BetaAbstractComputerToolset20260801`), the location is optional for `left_click`. `input.coordinate` holds `[x, y]`, or it is `None` in Python (null or undefined in TypeScript), which means to click wherever the cursor already is. The other field, `input.text`, names a modifier key to hold during the click, such as `"shift"`. The driver, the developer's subclass that operates the desktop, should handle both fields. In this Python method, `self.display` is the developer's own wrapper, and its `click` must accept a missing position.

```python
def left_click(
    self, context: BetaToolsetCallContext, input: BetaComputerLeftClickInput
) -> None:
    self.display.click(input.coordinate, input.text)
```